**Q: I'm new to this. Does the MCP finance group publish a step-by-step guide for configuring our cloud platform so that we're compliant?**

It doesn't. Product-specific compliance guides are out of scope for the Financial Services Interest Group (FSIG) of the Model Context Protocol (MCP) community. That exclusion covers step-by-step configuration for any individual host application, cloud platform or institution. The reason is one of category: instructions like these count as documentation for the product concerned, whereas FSIG's business is protocol work. The same answer applies whether the guide you want is for your cloud platform, for one particular host application, or for your own institution's setup.